Students who finish early need real work tied to the standard, and they need to see it on their own page. For that reason, Anthropic's `k12-lesson-differentiation` skill counts it as a failure when such a task is merely described in the teacher plan and never printed for students. Its ELA (English language arts) rules want the task linked to the lesson's strand, as independent reading or a writer's notebook extension would be, and printed on every one of the three student materials. Rule R5 calls it the anchor activity, stored in `shared.anchor_activity`.